**Is there one drop-in substitute for assistant prefill on Claude Sonnet 5.6? I inherited a Sonnet 4 codebase full of them.**

There isn't a single one. Claude Sonnet 5.6 returns a 400 error for a prefilled last assistant turn, so sort each prefill by its purpose:

- **It fixed the output format:** use structured outputs, and update your schema keywords and response handling. For classification, tools with enum fields are an alternative.
- **It skipped a preamble:** ask for a direct answer in the system prompt.
- **It headed off unwanted refusals:** write clear instructions in the user message, which is usually enough.
- **It reminded the model of context:** move the reminder into the user turn.
- **It continued an interrupted reply:** request the continuation in the user message.